Whichever Claude model an application uses, it can give Claude the ability to view and modify text files with a request to `/v1/messages`, the Messages API endpoint. The feature that provides this is the text editor tool, and its availability covers all models. The tool comes in dated versions, for example `text_editor_20250728`, and the version chosen should match the model that handles the request.